Pinning a package to a version in a Claude platform environment means writing the version the way its package manager expects, such as `package==1.0.0` for `pip`. With no version given, the latest one gets installed. You must validate yourself that both the package and the version exist. These rules belong to `BetaPackagesParams` in the beta Environments API.

```
package==1.0.0
```